A backend developer wanted Claude to reach every route on his API, so he had `/*` entered as the permitted path, as he would in a web server config. Claude's first call to `/graphql` was refused with HTTP 403 and a reason that begins "request blocked: this credential lists allowed API paths".

In Claude Tag's federated agent access, an authorization server connection can list **Allowed API paths**, and a request's path must be under one of them. In that list, `*` is not a wildcard. It matches only a literal `*`, so a listed path of `/*` doesn't cover `/graphql`. Capitalization must match as well, so a listed `/Orders` doesn't cover a request to `/orders`. To let the call through, an admin changes the allowed API paths so that `/graphql` is under a listed path, spelled in the same case.